A medicinal chemist doubts that a fallback project can ever be worth more than the original plan, and she wants a real case before she agrees to change course.

The Problem Inversion Strategies reference, in the scientific-problem-selection skill of Anthropic's Bio-Research plugin, offers the PROTAC story from lectures. It illustrates Comparable Goal Substitution, the strategy of swapping an unreachable goal for a different but equally valuable one. Goal A, which failed, was to degrade a specific therapeutic target. Goal B, which was achieved, was to map which kinases are degradable.

According to the reference, B is the more impactful result, because it delivered a general principle plus validation of the method. The work also produced what the reference calls an important discovery: target engagement does not equal degradation.